Mei leads the team that maintains a room booking app. She wants one checked-in settings file that gives every teammate the same booking tools in Claude, with no secret inside, and she wants to know what the finished file should look like.

In Claude Code, that file is `.mcp.json` in the project's root folder. Her entry describes a stdio MCP server named `rooms`, built with the MCP Python SDK:

```json
{
  "mcpServers": {
    "rooms": {
      "type": "stdio",
      "command": "uvx",
      "args": ["--from", "mcp[cli]==2.4.0", "mcp", "run", "path/to/server.py"],
      "env": { "ROOMS_API_KEY": "${ROOMS_API_KEY}" }
    }
  }
}
```

The `command` and `args` fields hold the command that starts the server, with the SDK pinned to version 2.4.0. The path is relative, so it works wherever a teammate cloned the repository, provided `claude` is started in the root folder. The `env` field names the variable `ROOMS_API_KEY` instead of holding an API key. Teammates need uv installed to get `uvx`.